An aging report cut to its top 10 entries gave receivables of USD 25,907, while the business was actually owed USD 37,055. The smaller figure was true of the slice and false of the business. To prevent this, a skill should draw totals from something unconstrained, like a full count or a balance-sheet line, mark any other total as partial, and never pass off a top-N summary as the book total. This handling of constrained and paginated API calls comes first among the concrete rules in the Small Business plugin's "Absent is not zero" file.